An e-commerce team has an agent clean up product listings, and some catalogs contain hundreds of items that get the same treatment. The developer wants a dollar limit attached to each job before letting it fan out.

Claude Managed Agents (beta) offers a session budget for this. When the agent has dynamic workflows on, meaning it can start runs that handle work with many pieces, the session should be given a budget. Workflows are on by default with the `multiagent_20261001` type, so the advice applies unless they were disabled. The budget goes on session creation, shown here in the Python SDK:

```python
session = client.beta.sessions.create(
    agent=orchestrator.id, environment_id=env.id, async_tools={"type": "enabled"},
    budget={"type": "limit", "max_list_cost": {"amount": "2500", "currency": "USD"}},
)
```

`orchestrator` is the coordinating agent and `env` its environment. The `amount` is a string counted in cents, so `"2500"` means $25, and `"500"` would mean $5.